An observations log holding de-identified user feedback is something users of the Claude for Healthcare plugin can share with its maintainers. Entries come from a question asked after an answer about a contract corpus has been delivered in chat, when the user is asked how the answer was. The skill that asks and records this is Anthropic's Contract Reasoning skill.